In Anthropic's guide "The AI investment firm," evals, which are tests built from a team's real work, serve two purposes. They show when a process is ready for the next stage, and they show when a new model can take over. The guide makes this point under its control "A person signs off," and its starting steps likewise tell a firm to move up a stage when the evals say so.